The phrase "think step by step" is unnecessary in a prompt once Claude's thinking is in use on the Claude API. Thinking, the work Claude does before it answers, already handles what that instruction asks for. The recommended starting point is a prompt without the phrase. If answers then come out shallow, raising effort is the first adjustment to try.